# When things happen in Zoom Meeting SDK Linux bots: a timeline

The partner-built Zoom plugin in anthropics/knowledge-work-plugins includes a scenarios guide for Meeting SDK Linux. It describes separate bots, and this timeline places their triggers side by side over the course of a meeting.

**After joining and starting raw recording (recording bot).** Only at this point does the bot subscribe to video and audio.

**On each video frame (recording bot).** A class derived from `IZoomSDKRendererDelegate` receives the frame through its override of `onRawDataFrameReceived(YUVRawDataI420* data)`.

**On each transcript result (AI Meeting Assistant).** The line joins the accumulated meeting context:

```cpp
meeting_context += speaker + ": " + text + "\n";
```

**Every 10 seconds (Monitoring & Quality Bot, Scenario 4).** This bot exists to monitor quality metrics and alert on problems. Having fetched `meeting_service->GetMeetingInfo()`, it schedules a GLib timeout, which is a function that GLib calls on an interval:

```cpp
g_timeout_add_seconds(10, check_quality, nullptr);
```

The `check_quality` callback reads jitter and `packet_loss_percent` from `GetAudioStatistics()`, and fps and width from `GetVideoStatistics()`, after confirming that each pointer is non-null. An alert fires if packet loss exceeds 5% or if fps falls below 15. Returning `TRUE` keeps the polling going.

**Every 30 seconds (AI Meeting Assistant).** The AI client examines the context for `extract_action_items`, `detect_decisions` and `identify_blockers`, and the output is kept as an insight.

**When the meeting ends (AI Meeting Assistant).** The context and insights are condensed into a summary, which is saved to a database and emailed to participants:

```cpp
void onMeetingEnded() {
    std::string summary = ai_client.summarize(meeting_context, meeting_insights);
    save_to_database(meeting_id, summary);
    send_email_summary(participants, summary);
}
```